Timings taken from the events of a Claude Managed Agents (beta) dynamic workflow run answer one question: when each phase and thread ran. They leave out what the workflow made those phases and threads wait for. For that reason, work on a finished run's quality, cost or speed begins with reading the workflow, before the agent or the client code is edited, and this holds even if the timeline appears to expose the cause. An exact edit that the owner has already specified is the exception: it is made, with a note that the workflow is unread and an offer to read it.